A developer who wants live captions in a React app built on the Zoom Video SDK for Web can find a sample in anthropics/knowledge-work-plugins. The partner-built Zoom plugin there has a video-sdk skill, and its transcription example supplies a TypeScript component with two props, `client: typeof VideoClient` and `isHost: boolean`. Both SDK names that it needs, `VideoClient` and `LiveTranscriptionLanguage`, come from the `@zoom/videosdk` package. The component is exported under the name `LiveTranscription`.

```typescript
export const LiveTranscription: React.FC<TranscriptionProps> = ({ 
  client, 
  isHost 
}) => {
```